An engineering director deciding which group should get a new AI tool first looks for how another large company sequenced it. At World Wide Technology (WWT), engineers went first, according to Anthropic's case study. WWT began using Claude in February 2026. By then Claude Opus 4.5 had already changed what the company's engineers expected from AI-assisted development, and WWT built an AI-native engineering summit around it. Marc DeSantis, Senior Director responsible for WWT's AI Center of Excellence, described the moment this way: "All the things that we've been talking about for the last two years are actually real now." The rest of the company received Claude later, in April, once engineering was on board.